**Idle timeouts and missing checkout directories in Claude Code 2.1.229**

Long thinking pauses could leave a gateway stream quiet enough for idle-timeout disconnects on Vertex and Bedrock upstreams, so Claude Code 2.1.229 put SSE keepalive pings into gateway streaming responses during those pauses. A separate change addressed Windows, where the self-hosted runner has no default checkout directory. Startup there now needs the directory given explicitly through the flag `--base-dir`.